**Key rotation and verifiers you built yourself**

A key rotation on the Access Transparency transparency log (beta) affects custom verifiers according to how they trust keys. One that pins the published fingerprints needs the new fingerprint and its switch date before that date arrives. One that holds the verifier key set locally fetches the set again upon meeting a signature whose key hash it lacks. In either design, verifying a checkpoint signed by the new key, plus a consistency proof to it from your saved checkpoint, covers every earlier entry.